An engineer tracing how Anthropic's Claude for Financial Advisors plugin pulls custodian data spots an apparent conflict. Every account number on the advisor's screen is partly hidden, yet the system still has to find each account somehow. He asks where the lookup information comes from.

The plugin's rules for account-only systems, which record accounts and owners but not households, separate the two needs. Everything shown to the advisor or written into a document shows each account number masked, and Claude is told never to show one in full. The read, the request that pulls data from the system, gets its way of looking up each account in its dispatch, the instructions sent with it. Where the system gives its own key for an account, that key goes in the dispatch. Otherwise the full account number does.